When a job in Claude Managed Agents does not need the web, the web tools should be switched off, and the rest of the agent toolset can stay available. The method is a default plus two exceptions. In Python, the default is `"default_config": {"enabled": True, "permission_policy": {"type": "auto"}}`. The exceptions are `{"name": "web_fetch", "enabled": False}` and `{"name": "web_search", "enabled": False}`, listed under `"configs"`. Both keys belong to a single entry in the `tools` argument of `client.beta.agents.create`, the one whose `type` is `agent_toolset_20260401`.